Linked billing (beta) has no automatic fallback to the developer. When a request is marked for a linked customer to pay through their Claude organization and Anthropic can't bill that customer, the Claude API refuses the request. The developer is never billed in the customer's place. The developer can send the refused request again as one that it pays for, unless Anthropic has limited its organization to billing customers.